`code_execution_tool_result_error` is the error form of the `content` inside a `code_execution_tool_result` block in the Claude Messages API. Apart from its `type`, the object has one field, `error_code`. The field accepts four values: `invalid_tool_input`, `unavailable`, `too_many_requests` and `execution_time_exceeded`. The two alternative forms of that `content` are `code_execution_result` and `encrypted_code_execution_result`.

```json
{
  "type": "code_execution_tool_result_error",
  "error_code": "execution_time_exceeded"
}
```